**Q: How do I shift seats from one organization to another in Claude for government? I raised the second one's number and got rejected.**

For organizations on the same billing account, a move is two edits on the **Seats** page of the tenant admin portal: decrease one organization's allocation and increase the other's. Order matters when the account's pool has no seats left. In that case save the reduction first and the increase second. Raising first would put the organizations above the pool's total for that seat tier, which is a likely cause of your rejection. The reduction also can't go below the number of people already seated on that tier in the organization giving up seats.